**Claude Compliance API setup for Claude Platform customers**

The Claude Compliance API is available to Claude Platform customers, and their way to get started with an integration is to contact their Anthropic sales team. The procedure in which a Primary Owner enables the API from Organization settings > API and a key is created there is the one for Claude Enterprise organizations. Reference material for the Compliance API is available on Claude API Docs.